**Are the seven considerations in the Anthropic and Accenture guide just a checklist I can tackle in any order?**

No, they come with a sequence. The guide "Deploying AI from pilot to production," which Anthropic wrote with Accenture and introduced on September 14, 2026, sets out seven considerations to be settled in chronological order. They span three stages: before the pilot begins, during the pilot phase, and in production. Some of the work therefore belongs ahead of the pilot itself, while other considerations apply only once the pilot is running or the program has reached production.